If Claude Desktop or claude.ai fails to load on a corporate network even though the `claude.ai` domain is permitted, one possible cause is a blocked Anthropic CDN host. The apps depend on these hosts for their code and user content. An administrator troubleshooting this symptom should check whether the proxy or firewall is stopping traffic to `assets-proxy.anthropic.com` or to the `*.claudeusercontent.com` origins, and allow them if so.